A platform engineer is writing one Python helper that sends the same test prompts to several Claude models. He wants a single setting for how hard the model works and plans to pass the same value to all of them.

That setting is the Claude API's `effort` parameter, which scales thinking and tool-use tokens, and not every model exposes the same range. Per the Claude Cookbook's cost optimization guide of August 9, 2026, Opus and Sonnet accept `low` through `max`, with the levels `low`, `medium`, `high`, `xhigh` and `max`. Haiku 4.5 does not take an `effort` parameter at all.

His configuration list therefore leaves effort empty for Haiku 4.5. The constants hold his model strings.

```python
configs = [
    ("opus · effort=high", OPUS, "high"),
    ("sonnet · effort=low", SONNET, "low"),
    ("haiku", HAIKU, None),
]
```